**Telling 404s apart on a continue request**

A 404 from `POST /v1/messages` on the Claude API can have more than one meaning when the request uses the beta `thread` field. The model may be unknown, which has nothing to do with threads, or the API may be unable to continue the stored conversation. The status code alone doesn't separate them. Look at `error.details.error_code`: the value `"thread_not_found"` marks a message thread that can't be continued, with no reason supplied.